**How to run a first scan with the Claude Security plugin in Claude Code**

Claude Security is available in Claude Code as a beta plugin that looks for security vulnerabilities in code. These steps go from installation to a fix.

**1. Install the plugin.** In Claude Code, open the plugin command:

```
/plugin
```

Through it, install `claude-security` from the official Anthropic marketplace.

**2. Run the plugin.** After installation, enter:

```
/claude-security
```

**3. Know what you want checked.** The plugin supports two scopes. It can check a whole codebase, or it can check only your own changes before you commit them. As for which projects qualify, Anthropic says the plugin works on any repository you can clone, meaning any repository you are able to copy to work on.

**4. Handle the fixes yourself.** The plugin can draft fixes as patch files, which are files that describe proposed code changes. Reviewing each patch file is your job, and so is applying it. Anthropic's changelog illustrates the flow with a Claude Code terminal in which `/claude-security` finds a verified SQL injection, a kind of vulnerability in database queries, and writes a patch for it. In such a case you would read the drafted patch and decide whether to apply it.